**Q: Claude for PowerPoint shows "Couldn't load your organization's settings". I've been through our gateway config twice. What am I missing?**

The message points at a different host. The Claude for Microsoft 365 add-in gets its settings from the Enterprise Admin Console, and this error means it couldn't get them from `api.anthropic.com`. Have the member select "Try again" first. If that fails, check these:

- **Network**: it must allow `api.anthropic.com`.
- **IP allowlist**, if you use one: it must include the address that the member connects from.
- **Tenant restrictions**, if you use them: they must list this organization's ID, which is the "Value" under "Desktop sign-in" on the Connection page.